**Finding out why a Claude Code background update failed**

To complete a failed background update of Claude Code, or learn what went wrong, run `claude update` from your shell. `claude doctor` won't explain it, because the line `Last update attempt: failed (install_failed)` carries only a date. No action is required to continue your session. The sign that a background self-update didn't install is red text in the session footer reading `Auto-update failed · Run claude doctor`.